An event planner uses Cowork in Claude Desktop with Claude in Chrome to compare venues across several booking sites. She used to clear the permission prompt with one blanket approval for everything in the browser. After an update she cannot find that choice on the card and suspects that something is broken.

Nothing is broken. Claude Desktop v1.32352.0, released on 2026-08-17, removed the "Allow all browser actions" option from Claude in Chrome permission cards in Cowork. The replacement is to allow each website instead. When a permission card appears for a venue's site, she allows that website, and she does the same for each other site that the task needs. The removal covered only the option on the cards: the switch in Settings was unchanged by that release.